**Q: Do I have to list every model and product to get my organization's full Claude token usage?**

No. On the Claude API's beta endpoint `GET /v1/organizations/analytics/usage`, the `models[]` query parameter defaults to all models and `products[]` defaults to all products. Send them only to narrow the report: `models[]` chooses the models to include, `products[]` chooses the product surfaces, and each takes up to 100 items.

Filtering and breaking out are separate steps. To see a value for each model, add `group_by[]=model`:

```
GET /v1/organizations/analytics/usage?starting_at=2026-03-01T00:00:00Z&group_by[]=model
```

That request covers all models and all products, with one row per model that has usage in the range. Call it with an Admin API key or a key with the `read:analytics` scope. Organizations with HIPAA readiness enabled receive a 400 error.